# Getting one score from two graders

An evaluation of Claude's generated code produces two numbers per test case: a model grader score for task following and a code grader score for syntax. The final step merges them, and a simple method is to add the two and divide by 2. In Python, the first number comes from `grade_by_model` and the second from `grade_syntax`:

```python
model_grade = grade_by_model(test_case, output)
model_score = model_grade["score"]
syntax_score = grade_syntax(output, test_case)

score = (model_score + syntax_score) / 2
```

This averaging code belongs inside the `run_test_case` function.